`open_questions` is the intake form field where the customer-inquiry-intake skill, in Anthropic's Claude for Manufacturing plugin, keeps the email of questions for the customer. The email is stored word for word and numbered as sent, so that a later chat can match each answer to its question without guessing. If the estimator says they changed the email before sending it, the skill stores the estimator's version instead.